A team building a tutoring agent keeps a spreadsheet that matches each Claude Platform capability they are experimenting with to the models it accepts. They plan to standardize on Claude Fable 5.2, and one row, for a capability still in early preview, lists only older models. The lead developer is about to keep an older model configured just for that experiment.

The row in question is Dreams, which is a research preview on Claude Platform. As of November 9, 2026, the day Claude Fable 5.2 launched, Dreams supports that model, whose ID is `claude-fable-5-2`. The team can add it to the spreadsheet and use it in their Dreams experiment.

One condition of the model itself belongs in the same row: Claude Fable 5.2 requires 30-day data retention and isn't available under zero data retention unless Anthropic expressly authorizes it.